An engineer automating inventory reports for a retail chain scripted the creation of her self-hosted environment through the Claude API. Now she is hunting for a matching call that gives the process on her server a login, and she can't find one.

In self-hosted sandboxes, a beta feature of Claude Managed Agents, that credential is the environment key. It authenticates the worker, the process that runs tool calls on your host, to the environment's queue. Only the Claude Console can generate it, even when the environment was created through the API. She opens the environment there and clicks **Generate environment key**.

On the worker host she then exports the key along with the environment ID:

```bash
export ANTHROPIC_ENVIRONMENT_KEY="sk-ant-oat01-..."
export ANTHROPIC_ENVIRONMENT_ID="env_..."
```

The `ant` CLI worker reads both variables when it runs. These steps apply to the Claude API; Console-generated environment keys don't work on cloud platforms.